**Getting just the best couple of passages**

Lars writes software for a gardening magazine and has its archive stored as embeddings, which are numerical vectors that represent text. A reader's question has been converted into a vector as well. He wants the two passages that fit it best, with some measure of how close each one is.

Step 5 of the RAG (Retrieval-Augmented Generation) flow in the Claude Academy course "Claude with Amazon Bedrock" provides this. It calls `search` on `store`, an instance of the course's custom Python `VectorIndex` class:

```python
results = store.search(user_embedding, 2)
```

The first argument is the embedding of the question. With `2` as the second argument, the call returns the two most relevant chunks, ranked by relevance. Each chunk comes with its cosine distance score, and lower distances indicate higher similarity to the question.